A new hire on a streaming-protocol team finds a tidy state diagram in the docs, then finds that the code tracks connection progress in half a dozen flags. She asks which picture a security audit should record as what the program does.

The Claude Security plugin's Early Reachability Audit recovers the implemented state machine from the code, not from documentation. Claude records the state variables, the dispatch structure and the guards that consult state, then the states, the transitions, and which handlers run in which states.

The audit notes that state is often implicit, held in scattered variables rather than an enum. In that case Claude records the variables and their write sites "rather than inventing a clean automaton". Her half-dozen flags would be listed as they are. This record is later compared with the ordering the protocol requires, and every gap between the two is a finding.